Whether an Ultipa database runs on Ultipa Cloud or is a self-managed Ultipa GQLDB instance, the same connector in the Claude marketplace applies to it. That connector takes the form of an MCP server, where MCP stands for Model Context Protocol, and it is published under the name Ultipa.